# How to draw and clear a web view with the Zoom Apps SDK

The Zoom plugin in the GitHub repository anthropics/knowledge-work-plugins is a Claude plugin for planning, building and debugging Zoom integrations. Its zoom-apps-sdk skill includes an API reference for `@zoom/appssdk`, and the calls below come from that reference.

**1. Initialize the SDK.** `config(options)` must be called first. It initializes the SDK and declares capabilities.

```javascript
const configResponse = await zoomSdk.config({
  capabilities: ['getMeetingContext', 'shareApp', ...],
  version: '0.16'
});
```

**2. Run a rendering context.** The Layers APIs begin with `runRenderingContext(options)`, whose `view` is `'immersive'` or `'camera'`.

```javascript
await zoomSdk.runRenderingContext({ view: 'immersive' }); // or 'camera'
```

**3. Draw the web view.** `drawWebView(options)` receives an identifier called `webviewId`, along with a position, a size and a `zIndex`.

```javascript
await zoomSdk.drawWebView({ webviewId: 'my-view', x: 0, y: 0, width: 400, height: 300, zIndex: 2 });
```

**4. Clear the web view.** The clearing counterpart, also among the Layers APIs, is `clearWebView(options)`. It takes a `webviewId`, and the example in the reference passes nothing else. The drawing and clearing examples both use the value `'my-view'`.

```javascript
await zoomSdk.clearWebView({ webviewId: 'my-view' });
```

**5. Add and remove event listeners where the app needs them.** An event listener is a handler function attached to a named event. `addEventListener` registers one and `removeEventListener` removes one. Both calls take the event name first and a handler function second.

```javascript
zoomSdk.addEventListener('onMeeting', (event) => { ... });
zoomSdk.removeEventListener('onMeeting', handler);
```

The skill keeps its complete event reference in a separate file, `events.md`.